**If I remember correctly, Anthropic's sample user API prompt wants different error messages in dev and in production. Is that so?**

That's correct. In the guide "Scaling agentic coding across your organization," the sample REST API prompt for Claude Code asks for "Detailed error messages for development, generic for production."

Its error handling section has three other requirements. Every endpoint should return errors in a consistent response format. The API should use appropriate HTTP status codes, and the prompt lists them: 200, 201, 400, 401, 403, 404, 409 and 500. Request validation errors should come with field-specific messages, so a failure identifies which input field was at fault.